**`find_curriculum_lessons` in the science sequence**

`find_curriculum_lessons` is the Learning Commons Knowledge Graph tool that `k12-lesson-differentiation` (anthropics/k12-teacher-skills) uses to find the science lesson being adapted. Claude calls it with the OpenSciEd author and exactly one lookup mode per call:

```
author="OpenSciEd"

ordinalName=...          # or
lessonName=...           # or
caseIdentifierUUID=...
```

The call does two jobs. It retrieves lesson context, and in Scenario B3, where the teacher named the lesson rather than uploading or linking it, it is how the lesson gets identified in the first place.